Dmitri leads a platform team whose repository mixes several subsystems, each with its own lint rules and type-checking setup. After Claude Code edits files, developers are supposed to switch to another terminal and run the right checker for that folder. They often forget, and the errors turn up in review.

Hooks, the Claude Code mechanism for automating actions, fit this gap. In a monorepo or large codebase, hooks can run per-directory linters or type-checkers after Claude edits files. Dmitri can set them up so that an edit under `packages/web/` is followed by the web package's linter and an edit under `packages/api/` by that package's type-checker. This works as a refinement once the base configuration is in place, such as per-directory CLAUDE.md files and `Read` deny rules.